A reader who wants to know how each run unfolded in a blind comparison of two skills finds `winner_execution_pattern` and `loser_execution_pattern` under `transcript_insights`. Adherence to the skill is recorded under `instruction_following`, where `winner` and `loser` each get a `score` and an `issues` list, as in this template entry:

```json
"winner": {
  "score": 9,
  "issues": [
    "Minor: skipped optional logging step"
  ]
}
```

The verdict itself sits under `comparison_summary`, in the fields `winner`, `winner_skill`, `loser_skill` and `comparator_reasoning`. All three objects belong to the JSON written by the skill-creator plugin's Post-hoc Analyzer agent.